Next month a municipal-permit software vendor moves from one Claude API prototype to five services, and its lead developer wants a checklist before clicking anything in the Claude Console. Workspaces, which split a Claude Platform organization's usage by project, environment or team, come with five recommended practices:

1. Decide on the structure before creating workspaces, weighing billing, access control and usage tracking needs.
2. Choose names that show purpose, in the style of "Production - Customer Chatbot" or "Dev - Internal Tools".
3. Configure spend and rate limits, which prevent unexpected costs and distribute resources fairly.
4. Review workspace membership periodically so that only appropriate users keep access.
5. Monitor workspace-level consumption with the Usage and Cost Analytics API.

For step 3, workspace limits that are left unset match the organization's limits, and a workspace limit cannot raise them.